**Q: Just curious: when the clinical-trial-protocol skill digs through ClinicalTrials.gov, does it work silently, and what does it actually take from each trial?**

It is meant to keep you posted. The skill, from Anthropic's anthropics/healthcare repository, tells Claude to inform the user when searching ClinicalTrials.gov and when reviewing trial details. From the similar trials it finds, Claude is told to extract the study design, such as a randomized controlled trial (RCT), single-arm or crossover study, plus the phase and sample size. It also records primary and secondary endpoints, duration, inclusion and exclusion criteria, the comparator, and the trial's status or results.